Asked to condense a pasted article, render a sentence in Spanish, or explain a widely known historical event, Claude can respond directly from its training. No outside operation has to run and no result has to be fed back into the conversation. A developer building summarization, translation or general-knowledge features on the Claude API can therefore send those requests without tool use and avoid the tool round trip.